**Diagnosing a Security posture comment message by when it appears**

The two comment-related refusal messages on the Security posture page look alike, and claude.ai may display them in other wording or another language. Their timing differs:

- The message about a comment that the page no longer shows for your organization appears only after you click **Attest** in the dialog box. The attestation shows nothing beforehand.
- The message about a comment that couldn't be loaded is visible on the attestation and in the dialog box, where **Attest** cannot be clicked.